**CQL fields in Confluence**

Confluence Query Language (CQL) filters on named fields, listed in the API reference of the confluence plugin in Anthropic's claude-tag-plugins repository. `type` takes `page`, `blogpost`, `comment`, `attachment`, `space` or `user`. `text` is full-text search. `content` applies to attachments and comments and holds the ID of the containing content, while `macro` matches pages that use a macro.

```
type  id  title  text  space  space.key  space.title  space.type
label  creator  contributor  mention  watcher  favourite
parent  ancestor  container  created  lastmodified  content  macro
```